**Q: So I've registered a reply tool on my Claude Code chat bridge, all wired up. How do I tell Claude to use it, and to answer in the right conversation?**

Say so in the `instructions` string of your MCP `Server` constructor. Claude Code delivers that string to Claude as context when the server connects. For a two-way channel, it should tell Claude to route replies through the reply tool and name the attribute of the inbound `<channel>` tag to pass back:

```ts
instructions: 'Messages arrive as <channel source="webhook" chat_id="...">. Reply with the reply tool, passing the chat_id from the tag.'
```

In this TypeScript example, `chat_id` is the attribute that identifies the conversation, and the `reply` tool takes it as an argument. Attributes other than `source` come from the `meta` param of your notifications. Channels are in research preview.